A single `compact_20260112` edit carries both settings needed to enforce a token budget with threshold compaction (Claude Messages API, beta): an `input_tokens` trigger and `pause_after_compaction`. The Python SDK client adds one to its counter when the stop reason is `compaction`. That check misses a pause where safeguards block the summary, since the stop reason is then `refusal`; looking for the `compaction` block catches every pause.

```python
TRIGGER_THRESHOLD = 100_000
n_compactions = 0

response = client.beta.messages.create(
    betas=["compact-2026-01-12"],
    model="claude-opus-5-6",
    max_tokens=16000,
    messages=messages,
    context_management={
        "edits": [
            {
                "type": "compact_20260112",
                "trigger": {"type": "input_tokens", "value": TRIGGER_THRESHOLD},
                "pause_after_compaction": True,
            }
        ]
    },
)

if response.stop_reason == "compaction":
    n_compactions += 1
```